**Comparing Sections 4.1, 4.2 and 4.3 of the NIH/FDA protocol template**

Study Design is Section 4 of the NIH/FDA clinical protocol template bundled with the clinical-trial-protocol skill in Anthropic's anthropics/healthcare GitHub repository. No text is entered under the main heading, so the content is divided among subheadings. Three of them have distinct jobs.

| Subsection | Its job | What the template asks for |
|---|---|---|
| 4.1 Overall Design | It describes the trial. | Hypothesis, phase, type of design, methods to minimize bias, number of groups/arms and intervention duration, single or multi-site status, intervention names, sub-study names |
| 4.2 Scientific Rationale for Study Design | It defends the control and the design. | Rationale for the type and selection of control and for the study design; known or potential problems with the control group |
| 4.3 Justification for Dose | It defends the dosing. | Justification of route of administration, planned maximum dosage and dosing regimen, including starting dose |

The difference between 4.1 and 4.2 is clearest with a design label. In 4.1 a writer records the type of trial, and the template's examples are randomized, placebo-controlled, double-blinded, parallel design, open-label, dose escalation, dose-ranging, adaptive, cluster randomized, group sequential, multi-regional, superiority or non-inferiority. In 4.2 the writer explains the choice, for example why non-inferiority was selected as opposed to superiority.

The control appears in both 4.2 and 4.3. Section 4.2 covers why a control such as placebo, active drug, dose-response or historical was chosen, and discusses its known or potential problems in light of the specific disease and intervention(s) being studied. Section 4.3 requires the dose justification for the control product(s) as well as for the study intervention(s).